## Reading `spawn.sh` line by line

In a self-hosted Claude Managed Agents environment, `ant beta:worker poll --on-work` runs on the host and calls a script once for every work item it claims. This script gives each session a container of its own:

```bash
#!/bin/bash
ANTHROPIC_WORK_SECRET="$(jq -r '.secret // empty')"
export ANTHROPIC_WORK_SECRET
exec docker run --rm \
  -e ANTHROPIC_SESSION_ID -e ANTHROPIC_WORK_ID -e ANTHROPIC_ENVIRONMENT_ID \
  -e ANTHROPIC_BASE_URL -e ANTHROPIC_WORK_SECRET \
  my-sdk-worker-image
```

**The `jq` and `export` lines.** The work item arrives as JSON on stdin. `--on-work` leaves `ANTHROPIC_WORK_SECRET` unset, so the script extracts `secret` itself. The worker needs this per-session credential to download attached memory stores to `/mnt/memory/`. Never log it.

**`docker run --rm`.** A store's mount path is derived from its name and is not configurable, so a store called "User Preferences" always takes `/mnt/memory/user-preferences/`, as it does on cloud. Two sessions sharing one filesystem would need that identical path and cannot mount the store simultaneously. A fresh sandbox for each session avoids the conflict automatically.

**The `-e` flags.** They forward the IDs and the secret. `ANTHROPIC_ENVIRONMENT_KEY` is deliberately absent, because it grants access to every session in the environment. Running on the secret alone requires `ant` CLI 1.32.0, Python SDK 1.5.0, TypeScript SDK 0.125.0 or Go SDK 1.72.0, or later.

**`my-sdk-worker-image`.** Sessions with memory stores need an image built around the Python, TypeScript or Go SDK worker, not `ant beta:worker run`. Its entrypoint constructs `EnvironmentWorker` and calls `handle_item()` without arguments; the IDs and secret come from the forwarded variables. The secret can also be passed as `work_secret=` (Python), `workSecret` (TypeScript) or `WorkSecret` (Go). An SDK poller on the host can replace the CLI poller.